Tax information in an estate brief is meant to show what a household's tax picture actually looked like, as background for the estate discussion; planning, recommendations and tax strategy fall outside it. The data comes from a look-back report limited to filed tax returns, which means asking for one on a will, a trust or another estate document is ruled out because none exists. Both limits are set for Claude by the `estate-and-tax-brief` skill in Anthropic's Claude for Financial Advisors plugin.